The Claude Code managed-settings assignment list, an organization's ranked mapping of user groups to settings profiles, has a version tag. When the list is replaced, the Claude Compliance API record `org_claude_code_managed_settings_assignments_updated` can report the tag on both sides of the change. The tag from just after the replacement is in `current_list_etag`, and the tag from just before it is in `previous_list_etag`. Either field may be absent or null.